Ingrid manages accounts for a mid-sized architecture practice. A partner says he passed an extra identity prompt in Claude yesterday before a sensitive change, but he cannot remember which way he verified. Ingrid would like to see it recorded.

That event appears in the Claude Compliance API activity feed as `step_up_authentication_succeeded`, which is recorded when a user completes an additional identity check to confirm a sensitive action. The request that narrows the feed to it is:

```
GET /v1/compliance/activities?activity_types[]=step_up_authentication_succeeded
```

The `method` field names the verification method the user completed. It has three possible values: `"device_key"`, `"webauthn"` and `"unspecified"`. Ingrid finds the partner's entry by its `actor` and reads `method` from it. Checks that did not pass are recorded under a separate type, `step_up_authentication_failed`.